# Worked example: one transport, two callers, `anthropic` Python SDK 1.x

A scheduling application calls the Claude API with the `anthropic` Python SDK and a calendar service with plain `httpx`. Both paths share a custom transport and the same event hook, a callable attached to the HTTP client that receives each response:

```python
import httpx


def note_response(response: httpx.Response) -> None:
    print(response.headers)
```

**What the upgrade changes.** SDK 1.x is built on `httpx2`, the maintained fork of `httpx`. The `request` and `response` arguments that `http_client` event hooks receive are `httpx2` types now. So are `APIStatusError.response`, `APIConnectionError.request`, the `.http_response`, `.headers` and `.url` of raw and streaming responses, and `cast_to=httpx.Response` on the low-level `client.get/post/...` methods. Attributes are identical, so the body of `note_response` is fine, while its annotation names the old class.

**Picking a route.** Editing imports would mean importing both packages and switching just the SDK-bound objects, which is awkward when one transport serves both callers. An application that shares clients, transports or exception types between the SDK and other `httpx` code is a case for `httpx2.alias_httpx()`, as is one that depends on tracing, APM or mocking tools that patch `httpx`.

**The edit.** At the very top of the entry point, before anything imports `httpx` or `httpcore`:

```python
import httpx2

httpx2.alias_httpx()
```

From then on `import httpx` and `import httpcore` resolve to `httpx2` and `httpcore2` process-wide, and the hook module needs no edit.

**If the shared code were a library.** Suppose the transport and hook were published as a package for other teams. The alias would be off limits there: a library never adds it to its import path for its users, and changes its imports to `httpx2` instead.